**My understanding is that Texas, Florida and Illinois all post Medicaid policy as PDFs you can download from a script without an account. Is that right?**

Yes, by the account of the state Medicaid policy checklist in the fraud-detection skill of Anthropic's anthropics/healthcare repository. It records that curl works with no login for all three. Texas publishes the TMPPM, its provider manual on tmhp.com, as monthly per-chapter PDFs. Florida's AHCA publishes its 59G-4 coverage policies as about 80 per-service PDFs. Illinois HFS publishes Chapter-200 handbooks as per-specialty PDFs running from A-200 to T-200. The checklist adds one warning for Illinois: HCBS (home- and community-based services) waivers are not on the Chapter-200 index.